**Q: To reuse the browser-use-demo in my own project, I figure I copy the tool and its JavaScript helpers, then rework the loop for my API setup. Is that the intended path?**

That is the intended path, with one more step for the interface. The README of the browser-use-demo in Anthropic's claude-quickstarts repository lists three steps for using it as a template:

1. Copy `browser.py`, the tool with all browser actions, and `browser_tool_utils/`, the folder of JavaScript utilities.
2. Adapt `loop.py`, the sampling loop for API calls and response handling, to your own API integration.
3. Build your own UI, or use `streamlit.py`, the demo's chat UI, as a starting point.

So the tool and its utilities are copied, the loop is adapted, and the Streamlit UI is optional.